**Long conversations and long responses in the Messages API**

Length causes two distinct problems for Claude applications. In a lengthy agent conversation, the wait for the first token matters, and sending just the new messages with each request shortens it for long-running agents. The Messages API feature that works this way is message threads. A lengthy response may instead stop and need to be picked up from that spot. Supplying a resumption token does this, through the feature named Resumable Messages.